**Inside my Ruby tool's `call` method, how do I get at the arguments Claude sent, and what should I return? I expected to dig through a hash.**

Arguments are available as methods on `input`, so fields named `a` and `b` are read with `input.a` and `input.b`. This applies to `Anthropic::BaseTool` subclasses used with the Anthropic Ruby SDK's tool runner, the beta helper that executes tools and sends results to Claude. The method can return a string: call `.to_s` on a number, or pass structured data to `JSON.generate`.

```ruby
# In a tool that adds numbers
def call(input)
  (input.a + input.b).to_s
end

# In a tool that reports weather
def call(input)
  JSON.generate({temperature: "20°C", condition: "Sunny"})
end
```

Either string is delivered as a single text content block.